The organizer of a regional trade conference has a spreadsheet of possible speakers with holes in it. Some rows lack an email address, some hold addresses three years old, and almost none have a phone number. He wants one plugin for Claude that covers all of these gaps.

According to its Claude marketplace listing, the Tomba MCP Server integrates with the Tomba.io API to provide tools for finding and verifying email addresses, enriching contact information, and discovering phone numbers. Those jobs line up with his spreadsheet. Finding applies to the empty email cells, verifying to the old addresses, enriching to the thin rows, and phone discovery to the missing numbers.

Among the server's listed tools are email_finder, email_verifier, email_enrichment, and phone_finder. He can start from the "Add to Claude" link on the Tomba MCP Server listing.